Five topics make up the scope of the Zoom plugin's skill for designing tool-call workflows with Zoom MCP. The first two are assessing whether MCP fits and drawing the boundaries between the REST API and MCP. The other three are hybrid architectures, expectations for connectors, and MCP routing that is specific to Whiteboard. All five are listed in `design-mcp-workflow`, which belongs to the partner-built Zoom plugin for Claude on GitHub at anthropics/knowledge-work-plugins.